**Open questions for MCP extension authors**

Does an extension bind the host, the client, the server or the agent, and what does each role do once the capability is declared? What must SDKs support natively, and how is an extension packaged? The Model Context Protocol (MCP) maintainers intend to settle these questions in one piece of work, which would also make added capabilities versioned changes to an extension and set auth apart as a separate area. The roadmap dated 2026-11-16 calls it the extension contract and lists the SDK Working Group and Core Maintainers as owners, without a firm commitment.